Kwame, a customer success manager, connected Claude Code to Zoom at nine in the morning and browsed recordings without trouble. He plans to come back to the work after lunch and wants to know whether the same credentials will still be good.

According to the MCP OAuth setup guide in the partner-built Zoom plugin for Claude, a Zoom OAuth access token expires after about 1 hour, so his morning token will have lapsed by the afternoon. The remedy is the refresh flow. When Kwame first exchanged his authorization code, he received an `access_token` and a `refresh_token`. The refresh flow exchanges that `refresh_token` for a new `access_token` and a replacement `refresh_token`. Kwame then updates `ZOOM_MCP_ACCESS_TOKEN` with the new value and restarts Claude Code or re-enables the plugin.